**Answering a computer use member call**

After your application takes a screenshot or performs a click for Claude, it reports back in a `tool_result` block on the Claude API. With `computer_toolset_20260801`, two rules govern that block. Its content is limited to two types, `text` and `image`. It must also repeat the toolset label that came on the call, and this holds for every member tool (the individual actions such as `type` or `zoom`). The field to include is `"toolset_name": "computer"`.